**How to get community skill suggestions from legal-builder-hub**

The legal-builder-hub plugin in Anthropic's claude-for-legal repository includes `/related-skills-surfacer`, a skill that suggests community-built skills related to your recent work. These steps cover how to trigger it and how to control it.

**1. Ask for suggestions.** The skill is meant to be used when you say "is there a community skill for this" or "what else is out there", or when you ask for skill recommendations. You can phrase it around a task, as in "what else is out there for X?"

**2. Check the wiring before expecting passive suggestions.** The skill's description says it also runs passively as part of other plugins' workflows. That passive pattern depends on a Stop hook: each sibling plugin must declare one that calls this skill, and this is not wired by default. Without the hooks, invoke the skill directly.

**3. Add a closing check to another plugin, if you want one.** Other plugins can include a light check at the end of a task, worded like this:

> "The legal-builder-hub found a community skill that might help with this kind of thing: [name] — [one-line]. Want to take a look?"

**4. Choose how much you want to see.** The new skill notifications setting lives in this file:

```
~/.claude/plugins/config/claude-for-legal/legal-builder-hub/CLAUDE.md
```

It takes one of three values. **All** surfaces any match. **Matching practice profile**, the default, filters suggestions by your practice profile, which is kept in the same file. **None** turns the skill off.